Someone moving the commerce-agents shopping agent from the Messages API runtime to the Claude Agent SDK needs replacements for three features. For web search, they add the Claude Code CLI's web tool, since `enable_web_search` has no effect there. Effort travels through `options.effort` in place of `thinking_mode`. Memory extraction does not happen on its own, so the host makes a call to `toolset.memory`. These three gaps belong to the `shopping_agent_sdk` package.